Owen, the Primary Owner of a law office's Claude Enterprise plan, requested a full copy of the office's data before leaving for a conference. The email with the link reached him at the hotel, and he plans to open it on a borrowed laptop where he has never used Claude.

The link alone isn't enough. To download a Claude organization data export, which Team and Enterprise Primary Owners request from Organization settings > Data and privacy, Owen must be signed in to his Claude account. He should sign in first and then open the link from the email. The order matters because the link may work only once and expires 24 hours after it's created. If it won't open, he can get a new one by repeating the export process.